A quarter's spend per claude.ai project is too long a range for one report, so it has to be fetched in parts, such as one request for each month. The cap is 31 days for Usage and Cost Analytics API requests grouped by project, project tag or both, a beta feature for Claude Enterprise. Adding a filter, asking for `1d` daily rows or switching to the usage endpoint keeps that 31-day maximum. Other dimensions and shorter time buckets have limits of their own.